**The model update went through, so why are sessions failing?**

A successful agent update doesn't prove that the workspace is ready for the new model. On Claude Managed Agents (beta), an agent can be switched to a model whose data retention requirement the workspace doesn't meet, and the trouble surfaces only once a session calls that model. Avoid this by verifying three things beforehand: the workspace can use the model, its rate limits for the model are high enough, and any retention requirement is met. When retention is lacking, the event that sessions emit is `session.error`.